**Files Claude creates during genomic analysis**

Claude's output files from a genomic analysis are fully editable. They include heat maps, pathway comparisons, and summary documents. A researcher can download them and continue working in whichever tools they prefer, so the analysis of gene expression data can carry on outside the conversation in which Claude generated the files.